**Q: When my main model is overloaded, can Claude Code switch to a backup automatically? I thought `--fallback-model` did nothing in interactive sessions.**

It can, and that belief about the flag is outdated. Claude Code 2.1.166, released on June 6, 2026, made `--fallback-model` apply to interactive sessions too.

The same release added the `fallbackModel` setting, which lets you configure up to three fallback models. When the primary model is overloaded or unavailable, Claude Code tries them in the order you gave, so put your preferred backup first. Three is the maximum that the setting supports. Use the setting when you want a standing chain of backups, and the flag when you are launching a session from the command line.